**Telling gateway sessions from Anthropic API sessions in Claude Code telemetry**

A value of `firstParty` doesn't prove that a Claude Code session used the Anthropic API directly, because sessions on a Claude apps gateway or on another gateway at `ANTHROPIC_BASE_URL` can report it too. That value belongs to the OpenTelemetry attribute `anthropic.provider`, whose other values include `gateway`, `bedrock`, `vertex` and `foundry`. When requests go somewhere other than the provider's own service through a Claude apps gateway, `ANTHROPIC_BASE_URL` or a provider's base URL variable, a second attribute reads `true`, and otherwise `false`. It is `anthropic.custom_base_url`. Claude Code v2.1.317 or later includes the pair when available.